# Reviewer's checklist: before drawing conclusions from a cloud session transcript

Use this list when reading a transcript that the Compliance API returned for a remote session, from the messages endpoint available to Claude Enterprise organizations.

- [ ] **Is the sequence the one that the API returned?** The default is oldest first, and `order=desc` gives newest first. If someone re-sorted the export by `created_at`, request the original. That field is a commit timestamp: neighboring messages can share a value or be slightly out of order.

- [ ] **Am I looking for something that is never included?** The transcript holds prompts, responses, tool calls and tool results as `text`, `tool_use` and `tool_result` blocks. Images and thinking blocks are excluded. Some messages that Claude received are not in it.

- [ ] **Have I assumed that a person wrote each `user` message?** The role alone does not establish that.

- [ ] **Did I read to the end of each tool result?** In some organizations, Claude passes connector text through a file, and the text normally appears as extra `text` entries closing the `tool_result` block. Outbound text follows the line `[Text from file sha256:<hash>:<path>]`. A saved connector result follows `[Text from file <path>]`. Check tool inputs and tool results alike. Entries can be missing, and local session transcripts do not have them.

- [ ] **Did I verify an entry before relying on it?** A tool can return text that imitates the header. For text sent to a connector, take an untruncated entry, drop its first line, compute the SHA-256 hash of the remaining UTF-8 text, and compare it with the hash in the `tool_use` block's `input`. A saved connector result has no hash, so this check is unavailable for it.